**Decision guide: adopting Claude for Financial Advisors**

Claude for Financial Advisors is Anthropic's suite of connectors (links to advisor systems) and skills (task-specific workflows). These questions sort out a firm's path.

**Does the firm already have an Enterprise license?**
If so, it opens Cowork, finds "Claude for Financial Advisors" in the plugin browser, installs it and follows the guided setup to connect its tools. Installing from the marketplace also works.

If not, Anthropic's announcement, originally published September 14, 2026, directed firms to request a license through a form. It also said that a one-time usage credit, intended to help with getting started on the plugin, would go to firms requesting a new license before the end of September 2026.

**Are client relationships kept in Salesforce?**
Salesforce is among the connectors that were already available in Claude. A quote in the announcement said the connection lets relationships that firms have built on Salesforce travel with the advisor, inside the permissions and controls those firms already have in place.

**Will the firm use the skills as they are, or adapt them?**
Anthropic allows either: firms can adopt the skills as is from its skill repository or adapt them to their own workflows, service model and house style. One quoted firm reported on in-house building. "MCPs are fundamentally changing how we build technology for advisors," it said, speaking of its integrations. With Claude and Zocks, an AI meeting assistant, integrated directly into its stack, the firm said its own development team could increasingly solve problems that once required months of configuration and dependence on outside partners.